**We disabled chat and Cowork, so Code is all our users get, right?**

*Our Claude Desktop on 3P config has `chatTabEnabled` and `coworkTabEnabled` set to `false`. I figured that still leaves only Code.*

Those keys no longer do that. Unified Claude, the single **Claude** tab for chats and tasks, is on by default in current versions of Claude Desktop on third-party platforms (3P). The default turns on chats and tasks even if `chatTabEnabled`, `chatAdvancedFileAnalysisEnabled`, or `coworkTabEnabled` is `false`. Since December 17, 2026, this includes configurations that used those keys to leave only Code on.

To keep only Code, set `desktopHome` to `off`. The Enterprise Admin Console does this for you if your settings left only Code on. With a bootstrap server, set the key in the bootstrap response.